More than 200 employees on Claude Enterprise: that is the internal adoption figure Anthropic's case study reported for one North American legal AI startup. In the same company, Claude Code was making its way through engineering. The company is EvenUp, whose platform for personal injury firms has Claude models do the reading, extraction and reasoning on case records, and whose own staff had taken up Claude too.